After moving records from an old system into a sandbox server, a data migration analyst named Ingrid wants to log where each new record ended up and confirm that the whole group was saved.

She sent the records as a FHIR transaction, a Bundle whose entries succeed or fail together. In the bundle reference of the `fhir-developer` skill, part of Anthropic's Claude for Healthcare plugin, a successful transaction returns HTTP 200 OK with a `"transaction-response"` Bundle. Each created resource has an entry with its server `"fullUrl"` and a `"response"`. That response holds `"status": "201 Created"`, a versioned `"location"` in the pattern ResourceType/id/_history/1, and a weak `"etag"` of W/"1". Ingrid logs these fields from entries such as this one:

```json
{
  "fullUrl": "https://fhir.example.org/Patient/123",
  "response": {
    "status": "201 Created",
    "location": "Patient/123/_history/1",
    "etag": "W/\"1\""
  }
}
```